Partway through a Claude Managed Agents session, an application may need the agent to adopt another persona, follow updated constraints, or account for information looked up at runtime. These changes should hold from the current turn onward and not just for one reply. The event built for this is `system.message`, whose content governs the turn it accompanies and every later one. Support depends on the agent's primary model.